The `version` path parameter of the Claude API's Get Skill Version endpoint, `GET /v1/skills/{skill_id}/versions/{version}`, is a string that selects which version of the skill comes back. It accepts a version ID, or the literal `latest` for the skill's most recent version. One exception applies: requests carrying the `skills-2025-10-02` beta header address versions by their Unix epoch timestamp instead.

```
GET /v1/skills/{skill_id}/versions/latest
```